A bike-rental startup lets agents on self-hosted Claude Managed Agents call a weather service and a maps service through the egress gateway. A developer reviewing stored passwords before an upgrade sees one with a percent sign in it and wants to rotate everything that same afternoon.

The review is worthwhile, but the timing is wrong. In deployments that use the egress gateway, code running in a sandbox could read an `environment_variable` credential if its value includes `%25` or finishes with `%2`. The developer should list the credentials that fit either pattern. The replacement has to wait until all of the egress gateways have been upgraded, because a new value issued sooner could be exposed as well. The exposed values stay valid until they are replaced.